Two kinds of credential can authenticate a call to Claude in Microsoft Foundry, and each has its own check. A Microsoft Entra ID access token must be valid and still current, which typically means under 1 hour old. An API key must be correct, and the Foundry portal shows it on the deployment's **Details** tab under **Build** > **Models**. Run the check that matches your method when a response says `Invalid API key` or `401 Unauthorized`.